# Worked example: tracing a date question through a Claude API tool loop in Python

This trace follows the question "What day is 103 days from today?" through a Python conversation loop for the Claude API, in an application that offers the tools `get_current_datetime` and `add_duration_to_datetime`. The loop comes from the Claude Academy course "Building with the Claude API", and its break condition is pseudo code.

```python
def run_conversation(messages):
    while True:
        response = chat(messages)

        add_assistant_message(messages, response)

        # Pseudo code
        if response isn't asking for a tool:
            break

        tool_result_blocks = run_tools(response)
        add_user_message(messages, tool_result_blocks)

    return messages
```

In this code `chat` sends the history to Claude, the `add_` helpers append to it, and `run_tools` executes the requested tools on your server.

**Pass 1.** The history holds the user's question. Claude's response is a ToolUse block, a request to run `get_current_datetime`. It is stored as an assistant message. Your server, not Claude, calls the function, and the output is added as a ToolResult block inside a user message.

**Pass 2.** With the current date in the history, Claude's response requests `add_duration_to_datetime`. Again the response is appended under the assistant role first, the server runs the function, and the result is appended under the user role.

**Pass 3.** Claude now has enough information and answers. That response is appended as an assistant message, the check finds no tool request, and the loop breaks and returns `messages`.

The finished history has six entries that alternate between user and assistant: the question, two pairs of tool request and tool result, and the answer.